Someone auditing a customer's Amazon S3 bucket for Claude Platform's Enterprise Frontier Safeguards (EFS) may ask whether the role that delivers transcripts can also open them. It cannot. The CloudFormation template grants that role writes under `transcripts/`, version listing there and permanent deletion of versions, and its policy contains no `s3:GetObject` or `s3:GetObjectVersion` grant. The IAM role in question is the transcripts role, named `anthropic-efs-${RoleDigest}-transcripts` once the template substitutes `${RoleDigest}`.